`bash blocked by auto mode · /permissions · Auto mode: [Data Exfiltration]` shows the form of a denial notice from Claude Code's auto mode, in which a classifier checks tool calls. The text in square brackets names what the classifier matched. When that name is a rule built into Claude Code, pass it without the brackets to `claude auto-mode defaults --label` to print the rule's full wording. For a notice naming the Git Destructive rule:

```bash
claude auto-mode defaults --label 'Git Destructive'
```